**Q: Seven platforms for the Claude Messages API sounds like a lot. Are there really seven different vendors?**

No, the seven platforms sort into four groups. Three are AWS offerings: Amazon Bedrock, Amazon Bedrock (bedrock-runtime), and Claude Platform on AWS. Two are Google Cloud offerings, namely Claude Models on Google Cloud (Anthropic managed) and Claude Models on Google Cloud (Google managed). Microsoft Foundry accounts for one more, and the last is the Claude API itself. That makes three plus two plus one plus one. The grouping doesn't change the support level, since the Messages API is listed as available for all models on all seven.